"If the slot can't be booked, do I have to script every follow-up?" The question comes from a developer building an ice rink's rental assistant on the Claude API, who has begun a flowchart of what to do after each kind of failure.

The flowchart can give way to the `is_error` flag. When a tool fails, the application returns a `tool_result` block (the reply to Claude's tool request) containing the error text and `is_error: true`. Claude, `claude-opus-5-6` in Anthropic's example, reads both the flag and the text and has three options:

1. Retry the call with corrected input.
2. Ask the user for clarification.
3. Explain the limitation.

For the rink, a badly formatted date could lead to a retry, while an over-limit party could lead to a question or an explanation. The loop simply continues while `stop_reason` is `"tool_use"`.